The Claude API version is a property of every request, with no exceptions: each call to the Claude API uses some version, such as `2026-10-21`. For calls made through the Anthropic Python SDK, the version follows from the major version of the installed `anthropic` package. Specifically, the SDK uses the API version that was current when its major version was released, and a different API version arrives with a different major release.